The conversation debugger is an internal tool that Delight.ai's engineers built with Claude Code. When one of the company's customer support AI agents has a problem in production, the tool fetches the conversation log, surfaces the system prompt, and shows expected versus actual behavior side by side. According to Clara Park of Sendbird's AI/ML team, the engineers run that analysis through Claude Opus to pinpoint where the fix belongs.